An internal admin tool for a hotel-booking assistant changes several workspace settings in one call. A response comes back saying that some of the changes might have been saved and others not. The developer starts writing code to work out which ones landed and replay only the rest.

With the Claude Platform Admin API and Enterprise Frontier Safeguards customer-owned storage (in beta), the recovery is simpler. Read the response's message. If it says to set `safeguards_storage` to `none` first, do so. Then send the same request again, because changes already saved aren't repeated.

The field's spelling depends on the SDK language: `safeguardsStorage` in Java and PHP, and `SafeguardsStorage` in C# and Go.

One case needs different handling. A create request that returns `workspace_created_incomplete` must not be resent, since the workspace already exists.